A client library that refuses its credential as badly formatted inside a Claude Managed Agents cloud environment may be looking at a placeholder. The agent's shell is given an opaque stand-in, with the true secret swapped in only at egress, so a local format check never sees the real value. For such a client, use a host-side custom tool, where your own process makes the call. The placeholder comes from a vault `environment_variable` credential, a feature not yet available in self-hosted sandboxes.